**What exactly is the "AWS SSO account ID"?**

*New admin here, configuring in-app AWS sign-in for Claude Desktop on 3P with Amazon Bedrock. Is the SSO account ID each person's username?*

No, it identifies an AWS account, not a person. The field **AWS SSO account ID** corresponds to the key `inferenceBedrockSsoAccountId`, and it holds the 12-digit ID of the AWS account that is assigned to your users in IAM Identity Center. The key is a string, available since Claude Desktop 1.6259.0:

```xml
<key>inferenceBedrockSsoAccountId</key>
<string>123456789012</string>
```

Swap in your own account's number. Set it together with the SSO start URL, SSO region and SSO role name. If a bootstrap server delivers the value, the user must approve it by default, unless machine-scoped device management set that server's address.